Contact first, accept second, and move eligible traffic only after confirmation. That order applies when you bring zero data retention (ZDR) to customers using Claude on any cloud platform. The early contact goes to your Anthropic account team, who might need to set up access beforehand, and the same team confirms that ZDR is on; don't depend on it before then. On Amazon Bedrock, an opt-in at AWS might follow acceptance. The agreement being accepted is the Platform Zero Data Retention terms.